The Market Researcher plugin in the Claude marketplace includes six components. They are competitive-analysis, comps-analysis, idea-generation, pptx-author, sector-overview and market-researcher. The last of these carries the same name as the plugin itself, written in lowercase with a hyphen, and it is listed as one component alongside the other five.